**Good first questions to ask a single august twin?**

The august connector's listing in the Claude plugin marketplace suggests several starter prompts for interviewing one digital twin, meaning a stand-in that august trains on your own data to respond as a particular person would. One targets a heavy user: "Ask a power user what almost made them cancel last month". Another addresses a colleague's twin: "Ask my support lead's twin what is eating their week". A third takes the view of someone who has just arrived: "How would a skeptical new signup describe what we do after five minutes?" You type these prompts in Claude, where the connector runs one-on-one interviews.